Two services at a library cataloging company read the same client record from Anthropic: a Ruby admin panel and a Java worker. For one consortium, the panel crashes calling a method on nothing, and the worker finds no value to unwrap.

Both have met a user profile with no Enterprise Frontier Safeguards (EFS) status. The `programs.efs` field returned by `GET /v1/user_profiles/{id}` is empty, and each language spells that differently:

| Where | Empty value |
| --- | --- |
| General | `null` |
| Python, Rust | `None` |
| Ruby | `nil` |
| Java | `Optional.empty()` |

Each service should test for its own empty value before it reads `programs.efs.status`. An empty field is a separate case from `pending`, `active` and `rejected`, and it calls for troubleshooting with the fixes for a customer with no status.